**Delete project timed out on a big project. Call it again, or leave it alone?**

Call it again, with backoff, so that attempts are spaced further apart instead of fired immediately. That is the rule for the Claude Enterprise Compliance API's Delete project endpoint on a project in the new projects experience whenever the call times out or returns a 5xx status. One exception comes first: if a response carries the `x-should-retry: false` header, don't repeat the call.

Needing more than one attempt is normal here, because a project with many sessions can take several calls to delete. A 200 means that the project is gone. If your last call never returned 200, check with Get project details.